The head of litigation at an energy utility has a setup interview ahead and wants to gather the right material beforehand. The cold-start interview of the `litigation-legal` plugin (Anthropic's anthropics/claude-for-legal repository) writes a house practice profile, persistent across every matter, with three pillars she can prepare for.

Risk calibration covers appetite, materiality thresholds, reserve/disclosure triggers, settlement authority, insurance profile and a severity-likelihood matrix.

Landscape covers the company, geographies, regulated status, dispute patterns, frequent adversaries, the outside counsel bench and internal stakeholders.

House style covers the board/audit committee memo format, reserve memo format, outside counsel directive style, privilege conventions and escalation norms.

Together these form the frame every matter is triaged against. She starts the interview with this command:

```
/litigation-legal:cold-start-interview
```